**Can I put the running result in one `user` message and the final result in a second `user` message right behind it? They're separate messages, so that should count as two steps.**

It doesn't count. The Claude API merges consecutive `user` messages, so your second message doesn't separate the two results. With async tools, where a custom tool call is first answered with `"status": "running"` and gets its output later, two results for the same call need a response from Claude between them.

In practice, the timing matters most when the work finishes while a request is in flight. Keep the output until the response to that request comes back. Then add it as a `tool_result` block, with the original call's `tool_use_id`, to the `user` message that follows that response.